**Anthropic approved us to offer Enterprise Frontier Safeguards to our customers. What's the first hands-on work?**

Set up your organization. For offering Enterprise Frontier Safeguards (EFS) to the customers you serve Claude to, which is in beta, that setup has three parts:

1. Accept the terms.
2. Connect your bucket, where safety data goes when your company is the holder.
3. Create your workspaces.

You do this once. Two platforms take a different route: on Amazon Bedrock, follow its own guide to apply and set up EFS, and on Claude Models on Google Cloud (Google managed), follow the Google Cloud setup steps for platforms in place of the standard steps.